**Getting a chore done and tracked without a follow-up message**

Delegating a small code change and then monitoring its pull request doesn't take two requests. Put three things in the same Slack message: the change itself, the conditions that count as done, and an instruction to follow the resulting pull request. Claude Tag handles all three in a channel where an admin granted the GitHub repository.

```text
@Claude in acme/data-pipeline, the deprecation warnings in the export module still reference the removed legacy-dates option. Remove the stale warnings and open a draft PR. Done means CI is green and the PR links back here. Then subscribe to your own PR, and when CI finishes or a review arrives, post here and tag me if anything failed.
```

Here "Done means CI is green and the PR links back here" is the definition of done.